An environment's allowed domains apply to anthropic.com's non-API hosts, www and docs among them, as of Claude Code 2.1.239. The reason is routing: when Bash or another tool contacts one of those hosts, the request passes through the session's network proxy. Anthropic's changelog lists this change for Claude Code on the web.